**Collecting OpenTelemetry data from terminal Claude Code**

An organization receives OpenTelemetry data from Claude Code in the terminal by giving its collector details in the Enterprise Admin Console, using **OTLP endpoint** and the related OTLP fields under **Desktop 3P > Telemetry & updates**. If `enduser.id` is missing from what arrives, the **End-user attribution** switch on the **Appearance** page may be off, since that removes it. Adjusting **Desktop telemetry export level** changes nothing for terminal sessions.